`contents` is the list inside the result that a Model Context Protocol (MCP) server returns when a client requests a resource. A Python client reads the first element of that list, since it typically needs only one resource at a time:

```python
result = await self.session().read_resource(AnyUrl(uri))
resource = result.contents[0]
```

The `resource` variable then holds the item whose MIME type and text the client goes on to inspect.